**Q: How many scheduled prompts can one Claude Code session hold, and how do I single out a particular one to remove?**

A session can hold up to 50 scheduled tasks at once. Each of these session-scoped tasks has an 8-character ID, and that ID is what you pass to `CronDelete`, the tool Claude uses to cancel a task. To find an ID, ask `what scheduled tasks do I have?`; Claude's `CronList` tool reports tasks with their IDs, schedules, next run times and prompts. When you start a fixed-interval loop such as `/loop 5m check the deploy`, Claude also confirms the job ID. Describing the task in words, as in `cancel the deploy check job`, is an alternative to quoting the ID.